`--format raw` in the `ant` CLI changes who does the paging for Claude Tag API lists. With that option, as with cURL, you request every page yourself. Without it, the CLI requests more pages for you, and the SDK's auto-paginating iterator does the same, so `limit` sets the page size but doesn't cap the total number of results. The Claude Tag API is a beta that only Claude Enterprise organizations can access.